**Mismatched strict tool call (Claude API term)**

A mismatched strict tool call happens in one of two ways: its input fails to fit the tool's JSON Schema, or it names a client tool that the request never listed. Either can occur with strict tool use, the mode that `strict: true` on a tool definition turns on. On models later than Claude 5.5, the visible result can be a response with a shorter list of tool calls than the developer anticipated. The API raises no error in that case, so code has to look at which `tool_use` blocks actually came back.